**`identity_token_provider=fetch_entra_token_via_federation`**

This argument in the Anthropic Python SDK passes a function, uncalled, to `WorkloadIdentityCredentials` for an Azure Kubernetes Service (AKS) pod. On each run, the function reads the file at `AZURE_FEDERATED_TOKEN_FILE` and requests a Microsoft Entra token. Wherever the identity token option takes a provider, the SDK invokes it again for every refresh. Other Anthropic SDKs name the option differently:

| Language | Option |
|---|---|
| TypeScript | `identityTokenProvider` |
| PHP | `identityProvider` |
| C# | `IdentityTokenProvider` |
| Go | `option.WithFederationTokenProvider()` |
| Java | `IdentityTokenConfig` |
| Rust | `.identity_token()` |